Suppose a PHP team gets its Claude access through Amazon Bedrock, Google Vertex AI or Microsoft Foundry and wants to know what Anthropic's tooling covers. All three platforms have a supported client in the official PHP SDK, `anthropic-ai/sdk`: `MantleClient` for Bedrock, `Vertex\Client` for Vertex AI and `Foundry\Client` for Foundry. One piece is missing from the PHP lineup, namely the Agent SDK, which is not available in that language.